Brainstorming with a furniture-design assistant feels sluggish: each suggestion is good, but designers lose their flow while waiting. The developer hesitates to dial Claude Fable 5 down, fearing results worse than the older model it replaced.

Reducing effort is the recommended move when a Claude Fable 5 task completes but takes longer than necessary, or when a faster, more interactive style is wanted. Effort is the primary control over intelligence, latency and cost on this model, and its lower settings still perform well, often exceeding what prior models achieved at `xhigh`. In Python:

```python
response = client.messages.create(
    model="claude-fable-5",
    max_tokens=4096,
    messages=[{"role": "user", "content": "Five leg styles for an oak side table"}],
    output_config={"effort": "medium"},
)
```

On Fable 5, the `high` default fits most tasks, `xhigh` the most capability-sensitive workloads, and `medium` or `low` routine work.